`explanation` is an optional field on a `results.jsonl` row in the `/claude-api build-eval` layout for evaluating Claude apps. It has the shape `{metric_id: str}` and holds rubric text from a judge, the model that grades outputs. The field is a sibling of `grade`, which carries the score itself as a bool, a number or a `{metric_id: number}` dict.

```json
{"grade": {"precision": 1.0}, "explanation": {"precision": "Every flagged item was relevant."}}
```